# Calling refresh_connection() from Python: what to catch and what to build

Anthropic's full refresh sample for Linked billing (Claude Platform OAuth, a Beta Service) renews a customer's OAuth tokens at `auth.claude.com`. Its Python version signals an unsafe refresh token with one exception:

```python
class RefreshOnHoldError(Exception):
    """The refresh token must not be sent again. Don't catch this to try again.

    If new_tokens is set, only the write failed: store those tokens.
    """

    new_tokens: ConnectionTokens | None = None
```

`refresh_connection()` raises it when the token must not go out again and keeps raising it on all later calls for that customer. C#, Java and PHP call it `RefreshOnHoldException`.

The exception has two readings. With `new_tokens` empty, inspect the stored record, where `on_hold` and `hold_reason` (`"lost"` or `"invalid_grant"`) show why the hold exists. With `new_tokens` set, the refresh worked and those tokens need storing. The sample treats a failed write as a storage problem: it repeats the write and never refreshes a second time for it.

The function already handles several risks. It sets `on_hold` before sending, so a crash can't lead to a resend. It locks each customer from the read of the old tokens to the write of the new ones. It gives the connection 2 seconds and the answer 10, and it makes a second request only within 4 seconds of the first, which fits the 30-second window for repeating a refresh and excludes timed-out requests.

Your part is the following:

- Call it per customer more often than every 10 minutes, because it acts when less than 10 minutes remain on the access token.
- Write `load_tokens()` and `save_tokens()` for your secret store.
- Supply a lock shared across replicas.
- Wait and resend after a `429` or a `503` refusal; the sample just reports an error.
- After a lost refresh, pause other customers' refreshes on every replica.